**How to track Zoom SDK minutes accurately**

These steps follow the accurate-tracking practices in the Zoom plugin's Minutes Calculation for Billing guide, part of the anthropics/knowledge-work-plugins repository.

**1. Receive webhooks for real-time tracking.** Webhooks are event notifications delivered to your own endpoint. The guide calls them "More accurate than periodic API polling". Its Meeting SDK example routes events by name, including these two:

```javascript
case 'meeting.participant_joined':
  handleMeetingParticipantJoined(payload);
  break;
case 'meeting.participant_left':
  handleMeetingParticipantLeft(payload);
  break;
```

**2. Save the event data yourself.** In the guide's retention table, the entry for webhook events is "Store your own", with no period given. The example handler for `meeting.ended` writes the meeting to a database for billing:

```javascript
async function handleMeetingEnded(payload) {
  const { object } = payload;
  
  await db.meetings.insert({
    meetingId: object.id,
    uuid: object.uuid,
    topic: object.topic,
    hostId: object.host_id,
    startTime: object.start_time,
    endTime: object.end_time,
    durationMinutes: object.duration,
    participantCount: object.participant_count
  });
}
```

**3. Handle reconnections.** Participants may disconnect and rejoin, so your tracking logic has to allow for one person leaving and coming back.

**4. Deduplicate participants.** The same user may rejoin multiple times, and the guide advises deduplicating for that reason.

**5. Store all times in UTC.** This is how the guide says to account for time zones, and it applies to every time you record while tracking usage minutes.